Each action function in a genealogy app's desktop automation checks for trouble in its own way: some return `False`, some print a warning. The maintainer wants failures handled in one place while Claude Opus 5.5 enters census records.

The Python processing pattern for the computer use tool (`computer_toolset_20260801`) puts that handling around the handler call. Handlers raise, and the loop over Claude's `tool_use` blocks catches:

```python
if failed:
    result["content"] = "Not executed: an earlier computer action in this turn failed."
    result["is_error"] = True
else:
    try:
        result["content"] = handle_computer_action(block.name, block.input)
    except Exception as err:
        result["content"] = f"Error: {err}"
        result["is_error"] = True
        failed = True
```

`result` is the `tool_result` being built for `block`, and `handle_computer_action` is the maintainer's function that performs the action. `failed` starts as `False` for each response. After an exception sets it, later actions in the same turn are skipped but still answered.